A student has cloned a sample project onto his laptop and wants an issue tracker on the internet to be able to call a server running on his own machine. The project is the Linear × Claude Managed Agents bridge quickstart in anthropics/claude-quickstarts, which lets people @mention a Claude agent in a Linear issue and get the reply as a comment.

Both Linear and Anthropic deliver events to the bridge over HTTP, so it needs a public address. Local setup therefore begins with the settings file and a tunnel, a tool that gives a local port a public URL:

```bash
cp .env.example .env
ngrok http 3000
```

`cloudflared tunnel` works in place of ngrok. He notes the public URL that the tunnel gives him and sets it as `BASE_URL` in `.env`. Every later setup step uses that URL, which is why it comes first.